# Worked example: why did the built-in SSH client connect?

An administrator manages Linux devices running Claude Desktop 1.52386.0 or later and wants every SSH remote session to use the device's OpenSSH client. She sets `sshTransport`, the setting that picks one SSH client for every host, but types `system-opensh`. New connections use the app's built-in SSH client.

**Step 1: match the value.** Claude Desktop recognizes these cases:

| `sshTransport` | Connecting client |
| - | - |
| Unset or `auto` | The platform's default |
| `system-openssh` | The device's OpenSSH client |
| `builtin` | The built-in client |
| Anything else | The built-in client |

The misspelled value falls in the last row.

**Step 2: correct it.** She changes the value to `system-openssh`. A user with a session still open remains on the built-in client, because a change applies to new connections and connected sessions keep their client.

**Step 3: consider the other route to the same symptom.** Had she left `sshTransport` unset or at `auto`, with `sshClientPath` (the setting that pins an `ssh` program) also unset, a device that can't start the OpenSSH client would use the built-in client for every connection until Claude Desktop restarts.

**Step 4: answer a follow-up.** A colleague asks whether choosing `builtin` on purpose would let them remove OpenSSH from the devices. It would not. With `builtin`, Claude Desktop continues to run the device's OpenSSH tools to evaluate the user's SSH configuration, look up host keys, and run the session's terminal.